Before renewing several software subscriptions, a finance analyst at an architecture studio wants a count of which services colleagues actually feed into their Claude chats. He has been asking team leads one at a time.

A better source is the Claude Compliance API activity feed (GET `/v1/compliance/activities`). It logs a `claude_chat_sync_source_created` activity when a sync source, a connection that brings external content into Claude chats, is set up. The activity's `provider` field names the external provider backing that source. Example values are `github`, `google_drive`, `outline`, `slack`, `salesforce`, `google_calendar`, `gmail`, `asana` and `mcp_resources`.

He can request the activities with `activity_types[]=claude_chat_sync_source_created` and group the results by `provider`. The field is a string and those nine values are examples, so the tally should keep a row for any other value it meets.